Prompt caching, Claude's feature for reusing prompt prefixes, is supported in two APIs on the Claude API, Claude Platform on AWS, and Claude Models on Google Cloud (Anthropic managed). The status depends on which API is called, and the model coverage is the same for both:

| API | Status | Models |
| --- | --- | --- |
| Messages API | Available | All models |
| Managed Agents | Beta | All models |